Clean-up is the fourth and last step of Route B, the cluster route of the Binder Gauntlet guide in anthropics/life-sciences. The user asks Claude to remove what it created for the run. According to the guide, Claude removes only objects that carry this run's labels, by name, and keeps the work volume until the user tells it otherwise. The guide also says that during a Route B run Claude copies the tables and selected models back from the work volume to the working folder as the run progresses.